**The `btgt_` `id` of a Bundle Target**

The `id` attribute of `anthropic_beta_claude_tag_bundle_target`, a resource in the Anthropic Terraform provider, identifies a Bundle Target: one Bundle attached to one Slack channel or one Slack workspace. It starts with `btgt_` and has two properties. No two Bundle Targets have the same `id`. The same Bundle and target also always give the same `id`, and this holds after a detach and a new attach.